**Doesn't `/claude-api migrate` already handle the thinking-signature stuff? Why is there a second subcommand?**

They do different jobs. `migrate` is the explanation. It describes the preserved-thinking check, which models such as Claude Fable 5.1 and Opus 5.5 use to validate replayed `thinking` blocks against the earlier conversation, and it lists the append-only form of each edit. `preserved-thinking-migration` is the executable form for a harness that already exists: it scans, measures, fixes and re-measures. Use `migrate` when you want to learn the rule and see how each edit should be rewritten. Run `/claude-api preserved-thinking-migration` when you have working code and need to find and repair the edits that it makes.